A successful response doesn't show that the model received all the earlier reasoning you sent. If the history contains reasoning generated under an account that is neither yours nor linked to yours, the API strips those blocks out first and then completes the request normally. This rule governs thinking blocks from Claude Fable 5.2 and Claude Mythos 5.2, which are usable only by the producing account and its linked accounts.